**We run a Synthflow voice agent that takes a lot of calls, and I can't listen to them all. Can Claude go through them and tell me what went badly?**

Yes. The Synthflow plugin for Claude includes a skill named call-review, which audits an agent's recent calls. It looks for four kinds of trouble: unresolved outcomes, repetition, dropout and compliance risks. One of the example prompts in the plugin's listing fits your situation: "Review the last 100 calls for my Appointment Booking agent and flag anything that went wrong." The plugin reaches the Synthflow voice-agent platform through Synthflow's hosted MCP server.